**Q: I'm new to tool use with Claude and I'm writing in Go. Do I have to write the back-and-forth myself, where Claude asks for a tool, I run it and send the result back?**

No. The Anthropic Go SDK (anthropic-sdk-go) includes tool helpers that do two jobs. The first is defining tools: the `toolrunner` package builds a `BetaTool`, which pairs a tool's definition with the Go function that executes it. The second is running the conversation loop: a `BetaToolRunner`, created through the beta Messages client with `client.Beta.Messages.NewToolRunner`, automatically passes messages between Claude and your tools until Claude produces a final response. Your part is to write the tool handlers and supply the starting messages.